**My plugin backups keep overwriting each other**

*Our script downloads plugin archives from the Claude Enterprise Plugins API and saves each under the file name in the response header. We end up with fewer files than versions. What's going on?*

The name in `Content-Disposition` comes from the plugin's name, and it is not unique, so separate downloads can land on the same path. Ignore it and build your own name from the plugin ID and the version ID. In the Python SDK:

```python
import anthropic

client = anthropic.Anthropic()

plugin_id = "plugin_01Hq3vX8kZcN2mB7pR4tY9wL"
version_id = "pluginver_01Km7tL4pR9xF5sU2zV3jP6q"

with client.organization.plugins.versions.with_streaming_response.download(
    version_id,
    plugin_id=plugin_id,
) as response:
    response.stream_to_file(f"{plugin_id}_{version_id}.zip")
```

Each version then gets its own file, and the name tells you which plugin and version it holds.